**My Zoom Rivet app now has two ports, one for the chatbot and one for Team Chat. Which one do I point event subscriptions at, and which one handles the OAuth install?**

The operational notes for the multi-client pattern in the Zoom plugin's rivet-sdk skill split the two jobs. Chatbot events should be subscribed to the `CHATBOT_PORT` endpoint, the port the `ChatbotClient` uses, which comes from `RIVET_CHATBOT_PORT` and falls back to 4001. The Team Chat OAuth install flow should be completed against `TEAMCHAT_PORT`, the port the `TeamChatClient` uses, which comes from `RIVET_TEAMCHAT_PORT` and falls back to 4002.